**Q: I keep seeing "scope" mentioned when people add MCP servers to Claude Code. What does that setting change?**

Claude Code has three installation scopes for a Model Context Protocol (MCP) server: local, project and user. The scope settles two questions: which of your projects load the server, and whether teammates receive its configuration. A local server loads in the current project only and is not shared. A project server also loads in the current project only, but your team gets it through version control. A user server loads in all your projects and is not shared. Apart from these three, administrators can deploy or provide MCP servers for every user through managed configuration.